Following setup steps on a second monitor, an Owner at a property-appraisal firm looks for the place to create a connect token and can't find it. The page is for a connection to a valuation MCP server that a former colleague made in claude.ai.

The missing **Connect tokens** section is a clue. In Claude Enterprise, an MCP tunnel whose page lacks that section is a research preview tunnel. Two other signs identify one: a **Beta** badge, or **Beta token** shown on the page. Any one of the three is enough.

Such a tunnel has its own procedure, called Upgrading from research preview. The Owner and the engineer read it first, before the standard setup of creating tokens and deploying the tunnel stack with Helm, Argo CD, `kubectl apply`, or Kustomize.